**Two of our automations edit the same Claude Tag resources. One occasionally gets 409 with no error code. What should it do next?**

Have it read the resource again, decide whether the change is still needed, and resend it if so. In the Claude Tag API, a beta for Claude Enterprise organizations, a `409` with no `error.details.error_code` means that something else changed or removed the resource while the request was running. If a code is present, look that code up instead.

Note the limit of this signal. A change that completes between your read and your write doesn't trigger a `409`. If the other automation finishes its edit in that gap, no `409` will tell you about it.